Having seen `connection from a non-loopback address` on every request in her Docker Compose trial, a developer at a wind-farm maintenance firm is inclined to ignore it when it shows up after the move to Kubernetes. Claude uses this link to read turbine service logs.

The warning comes from the proxy of an MCP tunnel in Claude Enterprise, and its meaning depends on the deployment. On Docker Compose it appears for each request, and it is expected when `peer_addr` is the address of the `tunnel-client` container.

On Helm it deserves attention, because something other than the pod's tunnel client connected to the proxy. She checks two things: that `networkPolicy.ingress.enabled` is `true`, and that the cluster's network plugin enforces NetworkPolicy. If she edits the setting, she then applies the change.